After a test run, a build engineer worries that his own installed copy of the command-line tool could end up inside the package tree of claude-agent-sdk-python, mixed in with his changes. He wants a way to exercise the build scripts that cannot reach the network or his real files.

The repository's `verify` skill combines two measures. Stub `curl`, `bash` and `powershell` executables go on a temporary `PATH`, so the real installer never runs. The script is then driven under `env -i` with an isolated `HOME`. That isolation matters because of `find_installed_cli()`: without it, the function could discover the real binary and copy it into `src/claude_agent_sdk/_bundled/`. With `$SB` as the temporary sandbox directory, the invocation looks like this:

```bash
env -i HOME=$SB/home PATH=$SB/stub:/usr/bin:/bin MARKER=$SB/m \
    CLAUDE_CLI_VERSION=2.1.208 .venv/bin/python scripts/download_cli.py
```